**In Python, how do I keep each streamed tool call's fragments in its own buffer and avoid crashing on bad JSON?**

Key a dictionary by `event.index` and catch `json.JSONDecodeError`. This loop uses the Anthropic Python SDK:

```python
import json
import anthropic

client = anthropic.Anthropic()
tool_inputs: dict[int, str] = {}

with client.messages.stream(
    model="claude-opus-5-6",
    max_tokens=1024,
    tools=[
        {
            "name": "get_weather",
            "description": "Get current weather for a city",
            "eager_input_streaming": True,
            "input_schema": {
                "type": "object",
                "properties": {"city": {"type": "string"}},
                "required": ["city"],
            },
        }
    ],
    messages=[{"role": "user", "content": "Weather in Lisbon?"}],
) as stream:
    for event in stream:
        match event.type:
            case "content_block_start" if event.content_block.type == "tool_use":
                tool_inputs[event.index] = ""
            case "content_block_delta" if event.delta.type == "input_json_delta":
                tool_inputs[event.index] += event.delta.partial_json
            case "content_block_stop" if event.index in tool_inputs:
                raw_input = tool_inputs[event.index]
                try:
                    parsed = json.loads(raw_input)
                except json.JSONDecodeError:
                    print(f"Invalid tool input: {raw_input}")
                else:
                    print(f"Tool input: {parsed}")
```

The start event creates an empty string, each delta appends its `partial_json` fragment, and the stop event triggers the parse. The `try`/`except` is needed because the accumulated string is not guaranteed to be valid JSON.